**Dispatching agent jobs from a queue shared by many customers**

A worker that pulls jobs for several end customers cannot attribute them all from a single Claude Agent SDK or Claude Code process. Start a separate process for each customer, and give it two things. One is a credential issued by the organization where that customer's user profile was created, never a claude.ai login. The other is the profile's `uprof_` ID in the `anthropic-user-profile-id` custom header. The separation is needed because a custom header applies to the whole process. Teams on Amazon Bedrock should ask their account team how to proceed.